**Worked example: bringing an existing skill under Terraform**

Suppose a team already has a Claude skill (a directory of files with `SKILL.md` at its root) that was published without Terraform. The team now wants to manage it with the `anthropic_skill` resource of the Anthropic Terraform provider. That provider is in public beta, may have breaking changes, and is installed from `anthropics/anthropic`.

Importing works by skill ID. With a resource named `example_skill`, the command has this form:

```shell
terraform import anthropic_skill.example_skill '<skill_id>'
```

The team's configuration should declare a `file` block for every file in the skill, all under one top-level directory, because any new version will contain the declared files and nothing else.

The resource has seven read-only attributes:

- `id` is the skill's unique identifier.
- `type` is the object type.
- `created_at` records when the skill was created.
- `updated_at` records when the skill, meaning its latest version, was last updated.
- `latest_version_id` is the ID of the newest version.
- `source` says where the skill comes from, and reads `custom` for a skill that Terraform manages.
- `source_sha256` maps the `path` of each file uploaded from disk through a `file` block's `source` argument to its SHA-256 in lowercase hex.

A week later, one teammate keeps the old habit and publishes a version outside Terraform. On the next apply, the `anthropic_skill` resource publishes the files from the Terraform configuration again. To have the teammate's edits in what Terraform publishes, the team must make them in the declared files.